Eight kinds of tool are covered by placeholders that plugin files use in place of product names. Calendars appear as `~~calendar`, chat as `~~chat` and email as `~~email`. Service management is written `~~ITSM`, knowledge bases `~~knowledge base`, and project trackers `~~project tracker`. The remaining two are `~~procurement` and `~~office suite`. Together they make up the connector categories of the Operations plugin, which Anthropic publishes in its knowledge-work-plugins repository on GitHub.